**Keeping the MCP Inspector's transcript faithful**

People open the MCP Inspector's Protocol tab to read what their server would receive from a client configured a certain way. An unrequested `server/discover` probe would undermine that by cluttering the recorded transcript, and it would also hang when a legacy stdio server, one from before MCP's 2026-07-28 revision, stays silent. For those two reasons the Inspector probes or pins a version only after a user opts into `auto` or `modern`, and the default `protocolEra` is `legacy`.